More than 50% of all code submitted for pull requests at Anthropic, as of July 2026, came from an agent. In his CISO's guide to agentic AI, Jason Clinton attributes the safety of this arrangement mainly to two controls: human review ahead of anything landing, and ephemeral virtual machines kept apart from the company's production keys and accounts. The author of that code was Anthropic's internal version of a Claude Tag-like system.